Whether Claude Code shows its approval dialog for delivered settings decides when one kind of marketplace header command may run. If an interactive session presents the dialog, the user's approval of those settings must come first. If the dialog is skipped, there is no question and the command simply runs. The rule concerns a marketplace `url` source's `headersHelper`, the command that generates request headers, when it is declared in server-managed settings.